A benchmarking harness for poetry prompts is meant to try every available Claude model. Its Rust author makes one list call and has begun sketching a loop to request the remaining results manually.

List methods in the Anthropic Rust SDK (beta) return one page at a time, so `client.models().list(ModelListParams::new())` alone gives a single page of models. Chaining `.auto_pager()` onto the call makes it possible to read every item, with the SDK fetching more pages as they are needed. Items are pulled one by one with `try_next()`:

```rust
let mut models = client.models().list(ModelListParams::new()).auto_pager();
while let Some(model) = models.try_next().await? {
    println!("{}", model.id);
}
```

The loop body sees one model at a time, and the harness needs no page bookkeeping of its own.